**Two fields and no schema to switch on Claude's memory**

Letting Claude store and retrieve files across conversations needs just two fields in the request's `tools` array. An input schema is not among them, since Anthropic-provided tools don't take one from the developer. The name isn't yours to pick either: it has to be `memory`. The type value that completes the entry is `memory_20250818`, which identifies the memory tool. In the Python SDK with `claude-opus-5-6`:

```python
import anthropic

client = anthropic.Anthropic()

message = client.messages.create(
    model="claude-opus-5-6",
    max_tokens=2048,
    messages=[{"role": "user", "content": "Continue the project from last session."}],
    tools=[{"type": "memory_20250818", "name": "memory"}],
)
```